Before exiting, the Rust client in the Model Context Protocol (MCP) client tutorial has to end its session with the MCP server and stop the server's child process. It handles both by removing the stored session with `self.session.take()` and awaiting `session.cancel()`. If no session is stored, the `if let` block is skipped. The method on `MCPClient` that holds this logic is `cleanup`.

```rust
if let Some(session) = self.session.take() {
    let _ = session.cancel().await;
}
```